An incoming request that claims a Claude Managed Agents session run has started must be verified before a self-hosted worker acts on it. The check takes the request body and its headers, and it yields the parsed event. TypeScript code performs it with `client.beta.webhooks.unwrap(body, {headers})`; Python code, starting from raw bytes, uses `client.beta.webhooks.unwrap(raw.decode(), headers=headers)`. For the Python client, put the signing key in the process environment as `ANTHROPIC_WEBHOOK_SIGNING_KEY`, which is where the client looks for the key that `unwrap()` uses.